The refusal category is a value that comes with a Claude refusal, which is the response to a declined request, and it has several possible values. Claude Platform documents them on the reference page Refusal categories. For each value, that page states what the category covers, which models return it, and how an application should handle it. A developer who has a category value in hand can look it up there before deciding what to do with the refused request.